**Q: Is there a validation call for an organization's external keys in the Anthropic TypeScript SDK, or only the usual create, read, update and delete?**

There is one. `client.organization.externalKeys.validate` takes only the key's ID, sends a POST to the key's `/validate` sub-path and returns an `ExternalKeyValidateResponse`. The full set has six methods:

```
client.organization.externalKeys.create({ ...params }) -> ExternalKey
// POST /v1/organizations/external_keys
client.organization.externalKeys.retrieve(externalKeyID) -> ExternalKey
// GET /v1/organizations/external_keys/{external_key_id}
client.organization.externalKeys.update(externalKeyID, { ...params }) -> ExternalKey
// POST /v1/organizations/external_keys/{external_key_id}
client.organization.externalKeys.list({ ...params }) -> ExternalKeysPageCursor
// GET /v1/organizations/external_keys
client.organization.externalKeys.delete(externalKeyID) -> ExternalKeyDeleteResponse
// DELETE /v1/organizations/external_keys/{external_key_id}
client.organization.externalKeys.validate(externalKeyID) -> ExternalKeyValidateResponse
// POST /v1/organizations/external_keys/{external_key_id}/validate
```

`retrieve`, `delete` and `validate` accept the ID alone, with no parameters object. Updating uses POST, and `create`, `retrieve` and `update` each return an `ExternalKey`.